**Zoom Rivet as an Orchestration Layer**

The partner-built Zoom plugin for Claude, kept in the GitHub repository anthropics/knowledge-work-plugins, helps plan, build and debug Zoom integrations. One of its skills covers the Zoom Rivet SDK. That skill's guidance was checked against four Zoom repositories: `zoom/rivet-javascript-sample`, `zoom/isv-rivet-starter`, `zoom/Rivet-Server-Sample` and `zoom/rivet-javascript`.

The validation supported one architectural description. In the skill's account, Rivet acts as an orchestration layer, and it supplies three things to an application:

- typed endpoint wrappers, through which the application performs API operations;
- webhook consumer methods, through which it handles events;
- OAuth helper behavior, which is embedded in the lifecycle of the client.

Because OAuth help lives inside the client lifecycle, that lifecycle matters. The skill confirmed a consistent pattern across the samples. A module client, the client object for one Rivet module, is instantiated with two kinds of options: auth options and receiver options. Handlers are registered before startup or close to it. Startup itself is a single call:

```js
client.start()
```

This call bootstraps the receiver, the server side of the client that the receiver options describe.

An application may use more than one Rivet module. In the multi-module samples that the skill examined, each module has a unique port, so two modules in the same sample do not share one. The picture that emerges is a set of module clients, each configured with auth and receiver options, each with its own port, and brought up by `client.start()`.